`execution_identity` appears at the top level of the example response of Get Agent (Amazon Bedrock), the beta Claude API endpoint that retrieves a Managed Agents agent. In that example it is an AWS IAM role. The object has two members: a `type` of `aws_role` and a `role_arn` that gives the role's ARN.

```json
"execution_identity": {
  "role_arn": "arn:aws:iam::111122223333:role/ExampleAgentRole",
  "type": "aws_role"
}
```